# Decision guide: updating Claude Desktop on shared and isolated computers

Anthropic recommends leaving auto-update on for Claude Desktop in third-party (3P) deployments. These questions identify machines that call for something else.

**Is the environment air-gapped?** Auto-update must be disabled. Your IT team becomes responsible for distributing each new version.

**Do several people with standard accounts share one Mac?** Automatic updates lead to password prompts there. After an update installs for one standard user, the others are asked for an administrator's name and password before the next update can install. After an update installs for an administrator, or an administrator answers that prompt, all standard users get asked. Stopping automatic updates and deploying each version yourself avoids this.

**How do you stop updates for these machines?** Put `disableAutoUpdates` with the value `true` in the place that would hold `releaseChannel`; admin console customers turn on **Block auto-updates** on the **Telemetry & updates** page. For the standard Linux package the key has no such effect, and the way to stop updates is to turn off Anthropic's apt repository.

**Should open apps move to a newly installed version without a click?** With `disableAutoUpdates` set, an open app shows **Relaunch to update** after your install. Setting `installedUpdateEnforcementEnabled` to `true` makes Claude Desktop restart itself when nobody clicks. Until you set it, that restart stays off.

**Would that restart reach a Windows PC with several users?** Weigh two risks first. The switch to the newest version on the device can end the tasks of anyone else signed in to that computer, and the newest version present may have been installed for a different person.